**I've used Claude heavily for a long time, and the migration screen says my account has too much data. What can I still do?**

When a personal Claude account holds too much data to move into a Team or Enterprise organization, the screen tells you so and "Bring what you can," the option that carries your content over, isn't offered.

Two paths remain. You can keep both accounts, which leaves the personal one active, and switch between it and your organization account from the account menu. "Start fresh" is also still available, but it moves nothing into the organization, closes your personal account, and can't be undone.